**I'm reading an announcement about Auto mode in Claude Desktop that mentions "client-side checks" and "server-side checks." Which is which?**

"Client-side checks" is the name those announcements use for the built-in safety check in Claude Code, the component that runs Claude Desktop's sessions. It reviews Claude's actions in Auto mode when the model provider doesn't, and it ends for all organizations on February 16, 2027, at 10 AM Pacific Time (18:00 UTC).

"Server-side checks" refers to the review performed by your model provider, which sessions request. If you deploy Claude Desktop on 3P with Amazon Bedrock Mantle, be aware that the similarly named **Server-side Auto mode checks** setting has no effect with that provider.